`Skipping connection (recent failure cached; retries automatically in 15 min, or edit the plugin config to retry now)` tells you that Claude Code didn't start a stdio MCP server provided by a plugin. The reason is that a connection to the same server failed less than 15 minutes earlier. This text takes the place of the error from that failed connection. When a fresh attempt is made and fails as well, Claude Code shows that attempt's own error instead of the skip message.